**I'm writing a type for memory versions from Managed Agents on Amazon Bedrock. What fields does the object have?**

A memory version, as returned by the beta List Memory Versions endpoint on Amazon Bedrock, has these fields:

- `type`, which is `"memory_version"`.
- `id`, the version's own `memver_...` identifier.
- `memory_id` (`mem_...`) and `memory_store_id` (`memstore_...`), the memory and the store that it belongs to.
- `created_at`, the time it was written, and `created_by`, who made the change.
- `operation`, the kind of change, and `path`, the memory's path at that write.
- `content`, `content_sha256` and `content_size_bytes`.
- `redacted_at` and `redacted_by`.

Make `path`, the three content fields and the two redaction fields nullable in your type, since each of them can be `null`.